Charts in Claude Slides are drawn on the slide by Claude. Tell it what data to show, or name the file or connected tool that holds the data. Each chart shows the data as it was when Claude built it, so if the numbers change afterward, you need to ask Claude to update the chart.